**404 and 400 from Retrieve remote session messages**

The Compliance API endpoint `GET /v1/compliance/apps/sessions/remote/{claude_remote_session_id}/messages` returns 404 in three cases: while the session is still `pending`, when the session has been deleted, and when the session lies outside the organizations the API key may read. It returns 400 when the session identifier is malformed. Remote session identifiers have the form `cse_...`.